**An organization setting that gates GitHub connections in Claude**

A member of a Claude Team or Enterprise organization cannot link a GitHub account to Claude while GitHub is turned off for that organization. Until the account is linked, the **+** menu in a chat has no **Add from GitHub** item either. The switch lives in **Organization settings > Connectors**, and having it on is a precondition on these two plans for connecting an account to Claude's GitHub integration.